Directors will meet soon, and the vice president of finance at a medical device distributor needs statements for them, along with an explanation of why some figures moved. She expects a board member to ask where a particular number came from. According to its Claude Marketplace listing, Rillet, an agentic ERP (enterprise resource planning system) powered by Claude, can generate board-ready reporting. Its AI agents produce financial statements, investigate variances, which are differences between compared figures, and explain what changed and why. The listing states that every number is traceable to the ledger, the company's record of accounts. On Rillet's description, she would have the agents prepare the statements and explanations, and she could follow any questioned figure back to the ledger.